Get Bundle Domain is one of the Claude API's beta organization endpoints for Claude Tag. It retrieves a single Bundle Domain, which is a network rule belonging to a Bundle. The request uses the GET method, and the path carries both the Bundle's identifier and the Bundle Domain's identifier:

```
GET /v1/organizations/claude_tag/bundles/{bundle_id}/domains/{domain_id}
```

One call returns one rule, as a `BetaClaudeTagBundleDomain` object.